The `modernize-review` command in Claude Code's code-modernization plugin covers a check that agents cannot make. In that plugin, agents mine business rules from legacy code, and a second agent checks every citation. The command's instructions say that "only someone who knows the business can say whether a rule is *right*". They give two examples of such a call: whether a truncation is intended or a defect, and whether a threshold is still the policy. For that reason `modernize-review` puts these rules in front of a person and records the answers.